A crossword-clue generator has a school district ready to onboard forty teachers next week, and the developer wants to swap in a shorter web address first. On Claude Platform, that swap would block the new sign-ups.

The product runs as a live Linked billing app, part of the Claude Platform OAuth beta, where customers link their own organizations and Anthropic charges them for the requests billed to them. Once such an app is live, editing its name, logo, homepage, or redirect URIs restricts new connections to people on its **Test users** list until Anthropic approves the edit. A rejection doesn't lift the restriction; it stays in force.

She should let the teachers link first and change the homepage afterward. If Anthropic invoiced her organization for its API usage, no change would start a review. OAuth is prerelease, so this behavior can change.